**What can stop Claude Desktop from reaching an SSH host**

A user tries to open an SSH remote session and the connection is stopped. The organization may not have allowed that host, the host's key may fail its check, or the device's SSH client may be the problem. Any one of these is enough to block Claude Desktop, so the allowlist, the host key and the SSH client are the three sources of connection errors to check.